**Could someone paste the complete type for one eval case in hillclimb v2? I'm modeling it in my own code and don't want to miss a field.**

The hillclimb state schema (v2) calls one row of the eval set an `Example`. These rows fill the `examples` array of `state.json`, and each has seven possible fields:

```ts
{
  id: string,
  prompt: string,
  split?: "train" | "val" | "test",
  tags?: string[],
  meta?: { [k]: any },
  attachments?: Attachment[],
  results: { [variant_id]: RepResult[] }
}
```

Make `id`, `prompt` and `results` mandatory in your model, since only those three are marked required. The other four can be left out: `split` takes one of three fixed strings, `tags` is an ordered list, `meta` holds arbitrary sidecar data, and `attachments` lists input artifacts. A `RepResult` is the record of a single run of the case.